**Q: I expected `insert_line: 1` for adding a header to a Python module with Claude's text editor tool, since line 1 is the top. Isn't it?**

Not for `insert`. The number names the line that the new text comes after, so 1 would drop the header below the existing first line. The beginning of the file is 0. Here is the `input` of a `str_replace_based_edit_tool` call that gives `primes.py` a module docstring:

```json
{
  "command": "insert",
  "path": "primes.py",
  "insert_line": 0,
  "insert_text": "\"\"\"Module for working with prime numbers.\n\nThis module provides functions to check if a number is prime\nand to generate a list of prime numbers up to a given limit.\n\"\"\"\n"
}
```

The triple quotes show up escaped because the value is a JSON string, and the text ends with `\n` after the closing quotes. Everything already in the file follows the docstring.